Amazon Bedrock's Messages API has a shorter progress updates list than Amazon Bedrock (bedrock-runtime). For these short notes between tool calls, which are in beta, it supports five models: Claude Fable 5.1, Mythos 5.1, Fable 5, Opus 5.5 and Sonnet 5.5. Four models that bedrock-runtime lists are absent, namely Claude Fable 5.2, Mythos 5.2, Opus 5.6 and Sonnet 5.6.